The host start flow in the Zoom plugin's Android Join/Start Pattern closes with a step on host-only features. The Android app applies these features conditionally, and the two examples named are recording and management controls. This is the third and final step of the start (host) sequence for the Meeting SDK in the partner-built plugin, found in Anthropic's knowledge-work-plugins repository.